**Authorization header with Bearer prefix (Claude Tag MCP servers)**

The `Authorization` header carries a bearer token from Claude Tag to a custom MCP server connected with **Fixed headers**, the option in which Claude sends a key or token with its requests and nobody signs in. The admin enters three values and then clicks **Connect**:

* Header name: `Authorization`
* Prefix: `Bearer`
* Last field: the token itself

The token should come from an account made for Claude.